Mei runs a contract review tool. A lawyer opens a session with a long instruction prompt and several documents, then asks a dozen follow-up questions. Mei wants each follow-up request to contain only the new question.

Message threads on the Claude API (beta flag `message-threads-2026-08-12`) do this in two request shapes, shown as Python dictionaries:

```python
first = {"system": system, "messages": history, "thread": {"type": "create"}}
later = {"messages": [new_message], "thread": {"type": "continue", "previous_message_id": previous.id}}
```

The first request sends the full `system` prompt and `messages` history and creates the thread. Every later request sends the new message plus the ID of the previous response (`previous.id`), and omits the system prompt, tools, and earlier turns because the thread holds them. Mei should expect no gain on the opening call, since it still uploads the whole conversation. The savings start with the second call.